**Subagent stalls and `/loop` wakeups in 2.1.113**

Claude Code 2.1.113 changed how stalled subagents and `/loop` wakeups behave. A subagent that stalls mid-stream fails with a clear error after 10 minutes, where it previously hung silently. For the `/loop` command, pressing Esc cancels pending wakeups, and the wakeups display as "Claude resuming /loop wakeup" for clarity.